A two-person studio running a language-learning app already has store screenshots, but the founders are unsure what to do with them next. One wants to look at what other apps publish, the other wants an outside critique, and both would like to test a new design before their next version ships.

According to its Claude marketplace listing, the AppScreens plugin goes beyond producing App Store and Google Play screenshots. It also includes screenshot inspiration, screenshot audits, A/B test planning and release preparation. An A/B test compares two versions of something to see which performs better. Each of these four areas has a matching skill in the plugin: screenshot-inspiration for gathering ideas, screenshot-audit for feedback, screenshot-ab-test for planning the experiment, and app-release-prep for getting the release ready. The studio's four questions therefore fall within one plugin.